How do you check a homemade sandbox image against a new release of self-hosted Claude Managed Agents on Kubernetes? The order is compare, rebuild, push, and it repeats with each upgrade, because sessions on a stale image may miss features or not start at all. The file to compare your Dockerfile with ships in the archive of the release you're moving to, at the path `kubernetes/sandbox/Dockerfile`.